A consultant named Lena runs several agents during one security review, and she has been retyping the terms of the job into some prompts and forgetting them in others. The Claude Cookbook vulnerability detection agent (April 2026, Python Claude Agent SDK, `claude-opus-4-7`) defines one `ENGAGEMENT_CONTEXT` block and passes it in `system_prompt` on every agent. The block records the scope of the assessment: authorized by the code owner, run in an isolated read-only sandbox, with findings headed for responsible disclosure. Every pipeline step then works from the same documented ground rules. The threat-model agent appends the block to the Claude Code preset inside `ClaudeAgentOptions`:

```python
system_prompt={"type": "preset", "preset": "claude_code", "append": ENGAGEMENT_CONTEXT},
```

Lena must keep all three claims true for any real target, so she checks them against her engagement before reusing the block.